Arjun stores conversations for a bicycle repair shop's support bot. To tidy his database, he trimmed whitespace and edited fields in the condensed-history block before sending it back, and requests started failing.

That block is a `compaction` block, and the Claude Messages API checks it against what it returned. Three HTTP 400 errors cover the checks:

- `compaction_signature_invalid`: the block's `signature` does not verify.
- `compaction_content_mismatch`: the block's `content` differs from the text that its `signature` recorded.
- `compaction_tool_changes_mismatch`: the block's `tool_changes` differs from what was returned with the block.

The code tells Arjun which field to inspect. If his cleanup changed the text in `content`, `compaction_content_mismatch` is the matching error. Storing the `signature`, `content` and `tool_changes` fields as they were returned, with no edits, keeps them in line with these checks.